A university's data engineer maps Claude activity records into database columns. Her schema has columns for chat and for Cowork, and some heavy users now show almost nothing in either, so she suspects a field she never mapped.

Those users may be on Chat and Cowork unified, which brings Cowork's features into claude.ai chat. The Claude Enterprise Analytics API exposes that usage in two forms, depending on the endpoint.

For user activity, and for skill, connector, and plugin usage, it sits in an object named `chat_cowork_unified_metrics`. For activity summaries, which give organization-level active user counts, it is counted in three fields:

- `chat_cowork_unified_daily_active_user_count`
- `chat_cowork_unified_weekly_active_user_count`
- `chat_cowork_unified_monthly_active_user_count`

She adds columns for the object's contents to her user, skill, connector, and plugin tables, and adds the three counts to her summary table.